**Q: What is `Claude-Agent` in claude.com/.well-known/sail, and can I copy those addresses into my WAF once and forget about them?**

The `Claude-Agent` entry at [claude.com/.well-known/sail](https://claude.com/.well-known/sail) lists the IP addresses that Claude's hosted browser uses. It is the place to look when you want to know where that browser's traffic comes from.

A one-time copy is risky, because those addresses can change over time and your web application firewall rule would go stale. Consult the current `Claude-Agent` entry when you build or review the rule. For more on recognizing this traffic, Anthropic has a support article on [how Anthropic-hosted browsers identify themselves](https://support.claude.com/en/articles/18234133-how-do-anthropic-hosted-browsers-identify-themselves-when-they-browse-the-web-on-a-user-s-behalf).